In a measured latency-optimization search for a Claude API workload, where many changes are weighed against each other on an eval, the options table lists the levers examined. A lever is a candidate change for making the workload faster, such as caching or a different effort setting. Each lever looked at gets one row, and the header reads:

```
Option | What it moves | Status | Result: seconds, quality, cost | Note
```

Levers that were considered but never run still appear, with the status "not tried" and a reason.